Lena, a consultant, is used to finishing an AI chat by hunting for download buttons, saving each file, and dragging it from Downloads into the client's folder. After her first analysis task in Claude Cowork, she scrolls through the conversation looking for the same buttons.

She doesn't need them. Claude Cowork saves the charts, summaries, and slide decks it creates directly to her working folder on her computer, so there is nothing to download from the chat and no extra step. Lena can say where the deliverable belongs when she writes the prompt, with a line such as:

```
Save the chart and a summary to my desktop folder.
```

When Claude finishes the analysis, she opens that folder and finds the chart and the summary already there.